The deployment notes for a karaoke-queue app include a manual chore: copy Claude's token-verification keys into an environment variable on every new server.

That chore should go away. For signing in with Claude, a Beta Service, signing keys are fetched rather than hardcoded. The app loads the discovery document, the published login configuration, from `https://identity.anthropic.com/users/.well-known/openid-configuration` and reads its `jwks_uri` field, whose value is `https://identity.anthropic.com/users/jwks.json`. The key set at that address holds P-256 elliptic curve keys for ES256 and RSA keys for RS256.

Each key has a `kid` and an `alg`. The header of an ID token, the token that identifies the singer who signed in, names the `kid` and `alg` of the key that signed it, and the karaoke app uses those to select the key.